**Two capacity questions for a production cutover**

How much traffic can the new model take, and does an existing commitment cover it? A team shifting production load away from `claude-fable-5` should answer both before the cutover. The limit shared by Claude Fable 5 and Claude Fable 5.1 doesn't apply to the destination, because `claude-fable-5-2` (Claude Fable 5.2) is rate limited independently. As for the commitment, Priority Tier works with Claude Fable 5 and doesn't support Claude Fable 5.2, which leaves committed organizations to make a separate capacity plan.